**I'm a student teacher still figuring out how to write objectives. How does the `k12-lesson-plan-creation` skill state the goals in an English language arts plan?**

Anthropic's skill puts them in the "Learning goal" section, which has three parts. The Big Idea is an enduring understanding, written in one sentence tied to the text and unit. The SWBAT ("students will be able to") bullets are drawn from learning components in the Learning Commons Knowledge Graph and name specific sub-skills. The Prerequisite gives the prior standard by code plus a gist, along with one sentence on the prior knowledge that the lesson assumes.